Storing an OAuth token for an MCP server such as Slack's `https://mcp.slack.com/mcp` in a Claude Managed Agents vault involves four pieces: the server URL, the access token, the expiry time and the refresh settings. In the Go SDK these map to `MCPServerURL`, `AccessToken`, `ExpiresAt` and `Refresh`. The expiry must go through `anthropic.Time(...)`. All four are fields of the beta type `anthropic.BetaManagedAgentsMCPOAuthCreateParams`, passed by pointer. Here `expiry` is a `time.Time` and `refresh` is an `anthropic.BetaManagedAgentsMCPOAuthRefreshParams`.

```go
auth := anthropic.BetaVaultCredentialNewParamsAuthUnion{
    OfMCPOAuth: &anthropic.BetaManagedAgentsMCPOAuthCreateParams{
        MCPServerURL: "https://mcp.slack.com/mcp",
        AccessToken:  "xoxp-...",
        ExpiresAt:    anthropic.Time(expiry),
        Refresh:      refresh,
    },
}
```